**Q: How do I enable Claude Approvals on a repo, and when can it start costing money?**

Commit a policy file. Claude Approvals, the GitHub pull request check that reports who still has to approve, turns on when a file at `.claude/approvals.yml` is in the repository's root on the repository's default branch. The policy file is where you set who has to approve a pull request.

Billing is tied to the same moment: once `.claude/approvals.yml` is on the default branch, Claude Approvals can start billing. Treat the merge that adds the file as the point where charges can begin, and confirm beforehand that your Claude organization qualifies and has usage credits for the model runs that the policy starts.